**Staying on current packages without pinning the exporter**

The maintainers of a birdwatching journal app avoid holding dependencies at old versions. Their TypeScript backend calls Claude with the Anthropic SDK, and importing the newest `@opentelemetry/exporter-trace-otlp-http` fails with "Named export 'SeverityNumber' not found".

Since version 0.300.0, that exporter requires a newer `@opentelemetry/api` than `@opentelemetry/sdk-trace-node` permits. To keep the latest exporter, remove `@opentelemetry/sdk-trace-node` and install the four packages that Anthropic SDK tracing uses in TypeScript:

```bash
npm install @opentelemetry/api @opentelemetry/sdk-trace @opentelemetry/context-async-hooks @opentelemetry/core
```

Next, set up the tracer provider again with these packages. A tracer provider is the OpenTelemetry object that creates spans and passes them to the exporter. The Anthropic SDK uses the one the application registers, so the Claude calls themselves don't change. Register it before the first call to be traced.